# Decision guide: which `/claude-api` subcommand updates aging Claude API code?

Claude Code bundles a skill called `/claude-api`. It loads Claude API and Managed Agents reference material for your project's language, and Claude activates it automatically when your code imports `anthropic` or `@anthropic-ai/sdk`. Its workflows start when you type a subcommand after the skill name at the Claude Code prompt, as in `/claude-api migrate`. Pick the subcommand by asking what is out of date.

| What is out of date | Subcommand | Claude Code version |
| :- | :- | :- |
| The model your code calls | `migrate` | Predates v2.1.221 |
| The Anthropic SDK's major version | `upgrade` | v2.1.236 or later |
| The API version your requests use | `api-version` | v2.1.307 or later |
| Instructions in prompts, skills and tool descriptions | `prompt-audit` | v2.1.221 or later |
| Context management and other agent harness code | `harness-audit` | v2.1.335 or later |
| Edits that invalidate preserved thinking blocks | `preserved-thinking-migration` | v2.1.282 or later |

**Three kinds of "newer".** `migrate` moves existing code to a newer model. `upgrade` moves the SDK to a new major version and updates your code for its breaking changes. `api-version` first updates the code for a newer API version and then switches your requests to it.

**Two audits.** Both look for material written for older models and propose fixes as a diff. Choose `prompt-audit` for the wording of instructions and `harness-audit` for the code around the agent.

**Lost reasoning.** If your integration edits earlier turns, its system prompt or its tool list, use `preserved-thinking-migration`. It finds the edits that invalidate preserved thinking blocks, measures how much reasoning each one drops, and proposes fixes one at a time, measuring again after every change.